Approve Connector Request does not always create something new. When the Claude Enterprise organization already has a Connector for the directory listing named in the path, this beta Admin API endpoint creates nothing. It approves the members who are waiting on the connector against the Connector that the organization already has.